`size_bytes`, `media_type`, and `file_name` in an Inference hooks file frame (Claude Enterprise only; file checks are in beta) can each reflect what the caller supplied. `size_bytes` may be caller-reported, and it's `null` if Anthropic doesn't know the size at send time. `media_type` is best effort: taken from the bytes where possible, else from the caller's claim, else `application/octet-stream`. `file_name` comes from the caller or is substituted by the upload route. Long names can be shortened, usually with the extension kept, so the characters right before the extension are unreliable.